**Terminology check: in Claude's Compliance API, does "remote session" simply mean "anything not on a user's machine"?**

No, the term is narrower. The remote session endpoints (`/v1/compliance/apps/sessions/remote`) return sessions from exactly four sources: Cowork, Claude Tag, Claude Duet, and the new projects experience.

Claude Code cloud sessions show the difference. They run on cloud infrastructure instead of the user's machine, yet they are not remote sessions, and the session endpoints do not return them. The same holds for Claude Code cloud scheduled tasks. There is one exception: when such a session belongs to a project in the new projects experience, it counts as a remote session. Coverage of the new projects experience is in beta, and the session endpoints are limited to Claude Enterprise organizations.